**I need to put Anthropic's label on a Cloud KMS key that already has our team's labels. Will gcloud wipe them?**

No, this command keeps the labels already on the key while adding the one that Claude's customer-managed encryption key (CMEK) verification requires:

```bash
gcloud kms keys update <your-key-name> \
  --project=<your-project-id> \
  --location=<region> \
  --keyring=<your-keyring-name> \
  --update-labels=anthropic-org-<ORGANIZATION_UUID>=true
```

Use your Anthropic organization ID in lowercase for `<ORGANIZATION_UUID>`. The four remaining placeholders come from the Google Cloud KMS key's full resource name, which has this shape:

```text
projects/<your-project-id>/locations/<region>/keyRings/<your-keyring-name>/cryptoKeys/<your-key-name>
```

Read the project, location, key ring and key name from their segments and copy them into the matching places. After labeling, grant Anthropic's service account access to the key.